`claude_insights_report_template_deleted` appears in the Claude Compliance API feed (`GET /v1/compliance/activities`) when an organization admin permanently deletes one of the organization's Smart Reports templates. A Smart Report is an aggregate usage analysis, and a template is what such reports can be started from. The `template_id` field, for example "itpl_01HX...", identifies the deleted template. Reports that were already started from it are kept.